`AnthropicFullAccess` is the broadest of the five managed IAM policies that AWS offers for Claude Platform on AWS. Its grant is `aws-external-anthropic:*`, a wildcard over the service's whole action namespace. The remaining four are `AnthropicReadOnlyAccess`, `AnthropicInferenceAccess`, `AnthropicLimitedAccess` and `AnthropicSelfHostedEnvironmentAccess`. Each of the five, broad or narrow in its actions, applies to `Resource: "*"`.